# Troubleshooting: failures in `claude plugin test` for a Claude Code mod

These entries cover test files for Claude Code mods that use the `claude-code/testing` kit.

## The test fails with `timed out after 5000 ms`

Every test has a time limit, and 5000 milliseconds is the default. Running past the limit fails the test. Raise it with `timeoutMs`, in an object placed after the test's name and before its body:

```typescript
test('slow case', { timeoutMs: 10000 }, async ($, on) => {
  // test body
})
```

The same object is where `options` sets the mod's configuration, as in `test(name, { timeoutMs, options }, body)`, and where a `plugins` array goes when the subject is a policy mod.

## The output says `in the test's store.set hook`

An `expect` failed inside one of your own stubs or hooks. A stub is a function you pass to `on` to answer a call in Claude Code's place. When it is a plain function rather than an async generator, a failed `expect` within it fails the test, the engine skips that hook, and the output names it. Look at the assertion in the named stub, here the one registered with `on('store.set', ...)`.

## Work scheduled with a zero-delay timer hasn't run

If the mod chains zero-delay `$.clock.after` calls and the test uses `const clock = mock.clock(on)`, add `await clock.settle()` before the assertion. It runs timers that are already due and leaves the time unchanged.

## The mod's `$.clock.now()` fails with `no implementation for clock.now`

Nothing is answering `$.clock` calls. Call `mock.clock(on)` before the test's first call on `$`.